**Terse:** Managed Agents session has spent about $3.40 of $5. Can I drop the cap to $3 to force a stop?

**Answer:** No. A new cap on a Claude Managed Agents session budget (beta) must be strictly greater than the list cost already consumed, which is the session's spend at public list rates. A value equal to or below it returns a 400: `budget.max_list_cost must be greater than the session's consumed list cost`.

Lowering is allowed as long as you stay above that figure. Read `usage.list_cost` and go at least a cent higher, since the reported value is rounded and can sit slightly under the exact cost being checked. A $3.50 cap in Python:

```python Python
client.beta.sessions.update(
    session.id,
    budget={
        "type": "limit",
        "max_list_cost": {"amount": "350", "currency": "USD"},
    },
)
```